The `skills/` directory of enterprise-devops, the sample Claude Code plugin in the plugin-structure skill's advanced example (plugin-dev plugin, anthropics/claude-plugins-official), gives each skill a folder of its own: kubernetes-ops, terraform-iac and ci-cd-pipelines. All three contain a `SKILL.md` file and a `references/` folder. The kubernetes-ops skill adds `examples/` and `scripts/`, and terraform-iac adds `examples/`. No `skills` field appears in the sample's `plugin.json`.

```
skills/kubernetes-ops/
├── SKILL.md
├── references/
├── examples/
└── scripts/
```